An IT administrator is tidying up old cloud sessions in Claude Code on the web. A weekly report runs on a schedule inside one of them, and he cannot recall which.

Claude Code 2.1.323 added a warning for this case. A cloud session's Delete dialog now warns when deleting the session will pause scheduled tasks that run in it, so he can check the dialog before confirming.

Two more additions in that release touch his work. If a scheduled task's run can't start because its settings require a sandbox that isn't available where it runs, a failure notification now reports it. And for new sessions on a self-hosted environment, the repository picker gained the No repository option, which he can choose when starting a session there.